An amateur radio club logs contacts in a desktop program, and a member has built an agent to copy paper logs into it. Text boxes go smoothly, but the list for choosing a frequency band often closes on the wrong entry, and dragging the thin bar beside the log overshoots.

The agent is Claude Opus 5.5 on the Claude API with the computer use tool (`computer_toolset_20260801`). Certain interface elements, dropdowns and scrollbars among them, can be tricky for Claude to work with mouse movements. When that shows up, the fix to try is in the prompt: tell Claude to use keyboard shortcuts for those controls. Claude can then send keystrokes with the toolset's `key` member, for instance to move between fields:

```json
{
  "type": "tool_use",
  "id": "toolu_...",
  "name": "key",
  "toolset_name": "computer",
  "input": { "text": "Tab", "repeat": 4 }
}
```